# Questions and answers about `ant profile`

These answers cover the `ant` CLI for Claude Platform, which keeps every sign-in under a named profile along with its organization and workspace.

**What is the `ant profile` command group for?**
Its subcommands look at and change profile state directly. They include `ant profile list`, `ant profile get` and `ant profile set`.

**I have forgotten which profiles I created. How do I find them?**
Run `ant profile list`. To learn which profile, credential source and workspace a command will use, run `ant auth status` and read the `(active)` rows.

**Which settings can I write from the command line?**
`ant profile set` accepts `client_id`, `console_url`, `scope`, `organization_id`, `base_url` and `workspace_id`. Changing `workspace_id` leaves already issued credentials as they were, so follow it with `ant auth login` under the same profile.

**What does a profile's `base_url` affect?**
With the latest version of `ant`, and unless you pipe a key or token to the command, requests made with `--profile` ignore `ANTHROPIC_BASE_URL`. They go to `--base-url` if you pass it, otherwise to the profile's `base_url`, and to `https://api.anthropic.com` if the profile has none.

**Why does my active profile seem to be ignored?**
An `ANTHROPIC_API_KEY` or `ANTHROPIC_AUTH_TOKEN` in the environment takes precedence over the active profile and over one named by `ANTHROPIC_PROFILE`. The CLI prints a note on stderr when that happens.

**Should my container or build pipeline use `ant auth login`?**
No. That command is meant for local development and scripting on your own machine. For CI, servers and containers, use Workload Identity Federation, which authenticates without interaction.